Policy commitments, DPA positions and PIA structure are the three things that setup of the privacy-legal plugin pulls out of a team's own paperwork. The inputs, called seed documents, are the privacy policy as a URL or file, the data processing agreement (DPA) template and a single reference privacy impact assessment (PIA). Where the DPA positions differ from the stated ones, Claude is told to note the deltas. These instructions come from the cold-start-interview skill in Anthropic's claude-for-legal repository.